**Getting decisions and action items from a Slack channel or thread**

Key decisions and action items in a Slack channel or thread can be pulled out in a summary that Slack's AI delivers promptly and tailors to the user who reads it. Anthropic's Slack case study describes this as one of the ways Claude models enhance Slack's AI. The feature is called Instant Summaries.